**Our connector already gets the Continue with Claude dialog. Do I really have to touch our own login page too?**

Yes. For signing in with Claude (beta), put a Claude sign-in button on your login page alongside your other options. Someone who created their account through Claude while adding your connector has no password with your product, so that button is how they get back in on a later visit.

Two more groups need attention. Some people never see the dialog box in Claude that offers **Continue with Claude**, so your login page has to keep working for them. You should also plan for people who lose access to Claude.